**Zoom has separate sample repos for generating JWT signatures for the Meeting SDK and the Video SDK, right?**

Correct, there is one for each SDK. The curated list of official Zoom repositories in the Zoom plugin (`partner-built/zoom-plugin` in Anthropic's `knowledge-work-plugins` repository) describes `zoom/meetingsdk-auth-endpoint-sample` as generating Meeting SDK JWT signatures. Its counterpart, `zoom/videosdk-auth-endpoint-sample`, generates Video SDK JWT signatures. JWT stands for JSON Web Token. The two names differ only in their prefix, so check it before cloning: `meetingsdk-` for the Meeting SDK and `videosdk-` for the Video SDK.